**Four mistaken assumptions about paying for Claude across clouds**

*"Every Claude model on Google Cloud can be pinned to a regional endpoint."* Claude Models on Google Cloud (Google managed) offers regional endpoints for Claude Sonnet 4.6 and earlier models. Starting with Claude Sonnet 4.5, Claude Haiku 4.5 and Claude Opus 4.5, it offers global endpoints and multi-region endpoints, which route dynamically within a geographic area. Choosing multi-region or regional adds a 10 percent premium over global.

*"The first-party Claude API uses the same regional endpoints as the clouds."* The first-party API is global by default. Its data residency options and their prices are its own, apart from the regional and multi-region endpoints of Amazon Bedrock and Claude Models on Google Cloud (Google managed).

*"AWS Cost Explorer will break down Claude Platform on AWS spending."* Cost Explorer shows aggregated Claude Consumption Units (CCUs), the $0.01 USD unit in which the marketplace invoices usage. The real-time breakdown is in the Claude Console, reached through the AWS Console. The Azure counterpart for Claude in Microsoft Foundry, Azure Cost Management, also shows aggregated CCUs.

*"A private offer accepted later will cover earlier usage."* Discounts on Claude Platform on AWS cannot be applied retroactively to usage incurred before the private offer is accepted. During sign-up on the **Claude Platform on AWS** service page, the AWS Console searches for a private offer associated with your account and prompts you to accept it in AWS Marketplace. Your Anthropic account representative provides the terms of the offer.